**Q: How do I change the US encryption key and drop the EU one on a Google-managed project, without affecting other regions?**

Send `cmek`, the customer-managed encryption key control, with `type: "enabled"` to the Claude API beta endpoint Update Google-Managed Project Data Controls. That type turns the control on, or changes its keys while it is on. The optional `external_key_ids` map is keyed by region code, such as `us` or `eu`. An External Key ID (`ekey_...`) sets that region's key, `null` removes it, and a region you leave out keeps its key.

```json
{
  "cmek": {
    "type": "enabled",
    "external_key_ids": {
      "us": "ekey_01SDCCSbTxrXDpWc1phhtcfK",
      "eu": null
    }
  }
}
```

While the control is on, at least one region must have a key.